`CLAUDE_CODE_ATTRIBUTION_HEADER=0` has a specific use on Claude Code versions before v2.1.181. The setting omits the attribution block from the start of the system prompt, and on those versions the block included a per-request token on custom base URLs and Microsoft Foundry connections. Set it there in three cases: an LLM gateway caches on the request body, an LLM gateway forwards requests to a third-party provider, or Claude Code connects to Microsoft Foundry directly.

```bash
export CLAUDE_CODE_ATTRIBUTION_HEADER=0
claude
```